Credentials belonging to a custom tool stay exposed to neighboring code as long as that code runs on the same self-hosted worker host and can reach them. In Claude Managed Agents (beta), the neighbors include whatever the agent executes through `bash`. Developers sometimes expect one setting to close this gap, the tool's permission policy, but it only determines if the model's call to the tool is carried out, and Anthropic cannot enforce it against code on the worker's host.